The change ticket at a ski resort has one line: make the lift-maintenance agent's server take model answers whole, because the relay rejects incremental delivery. A reviewer sends it back and asks what has to happen first.

For a self-hosted Claude Managed Agents server, turning off streaming begins outside the server's own configuration. Step one is raising the read timeouts of the model gateway, the relay for model calls, and of its proxies. They should match `limits.model_call_timeout`, which is 20 minutes by default. Those same timeouts are the fix when long replies fail without streaming, so doing this first avoids trading one failure for another.

The provider and `streaming` changes follow. A server on another provider drops settings that `gateway` doesn't accept, such as `inference.model_fallback`, or it won't start, and then switches to `gateway`. Last, `inference.gateway.streaming` is set to `false` and the change is applied.